The spinner on an art-commission marketplace never stops. The page opens the Claude login in a pop-up and waits for the browser to come back to its callback URL, expecting either a code or an error there. Meanwhile the pop-up shows an error page and goes nowhere.

Waiting longer won't help. In signing in with Claude, which is in beta and can change, a standard authorization request with a missing or invalid parameter ends on an error page with no redirect. The callback handler receives nothing to act on.

The fix belongs in the code that builds the URL for `https://auth.claude.com/oauth/authorize`: find the parameter that is absent or wrong and correct it. If the parameters check out, look at scopes, because a scope that isn't allowed for the app gives the same symptom. Turn it on from the **Permissions** tab, or don't request it.